The search backend behind a patent-landscape tool accepts only short queries, and its Claude agent keeps writing long ones. The developer has to decide between trimming them and rejecting them.

Anthropic's DeepResearch Bench II harness had a comparable limit. On November 3, 2026, queries over 120 characters were cut at the last whole word, and the agent was told so. The cut hit 57% to 59% of searches on pre-release Claude Fable 5.2, 49% on Claude Sonnet 5.5, and 26% to 31% on Claude Opus 5.5 and Claude Fable 5.1.

Follow-up runs on November 6 and 7, 2026, tried both policies. On 43 tasks, Claude Fable 5.2 at `high` effort scored 0.9 points below Claude Opus 5.5 with cutting and 1.9 below with refusal. The 1.0-point difference was not a measurable change, so the results favor neither. If he trims, telling the agent matches the measured setup.